# An author's walkthrough: testing a Claude Code plugin before sharing it

Priya has written a Claude Code plugin called `formatter` and keeps a copy on disk. She tests it in stages.

Her first check involves no installation. She starts Claude Code from her shell with the `--plugin-dir` flag, which loads the plugin for that one session.

Next she tries the route her coworkers will use, installing from a marketplace, which is a catalog of plugins. Her directory `my-marketplace` holds `.claude-plugin/marketplace.json`, so in a session she runs:

```text
/plugin marketplace add ./my-marketplace
```

An absolute path, or a path to the JSON file itself, would work too. She keeps the leading `./` because relative paths must begin with `./` or `../`; Claude Code would take a bare `name/name` for a GitHub repository. The command also has a short form, `/plugin market add`, and a shell form, `claude plugin marketplace add`. Besides local paths, it accepts a GitHub repository, a git repository on any host, or the `https://` URL of a hosted `marketplace.json`. She runs `/plugin` and sees her marketplace on the **Marketplaces** tab, which confirms the add.

Priya used the `defaultEnabled` field to make the plugin start turned off, so after installation it stays off. She turns it on with `claude plugin enable formatter` in her shell, and notes that the **Installed** tab of `/plugin` can do the same.

Her rollout notes cover two places with no plugin browser. Coworkers in JetBrains IDEs follow the terminal steps, because the JetBrains plugin runs Claude Code in the IDE's terminal. Those using the Agent SDK load plugins through the SDK's plugin option.